**`assistant_response` event for SendUserMessage text (Claude Code 2.1.332)**

`assistant_response` is the OpenTelemetry event that Claude Code 2.1.332 added for text Claude sends through SendUserMessage or through Cowork's message tool. It depends on one condition: response logging has to be on. The same release names `OTEL_LOG_ASSISTANT_RESPONSES=1` as the setting for response logging. With logging off, this event is not produced for those messages.